**Checking how much a security Project is spending**

Costs in Claude Security scale with the size of your repositories and how often they change, so teams may want to follow spending for each Project, the group of repositories that acts as the billing unit. This beta feature for Claude Enterprise accounts reports two views of a Project's cost: a month-to-date figure and a per-day figure. To see them, go to the Project's settings and open Usage.